This import statement brings in the Model Context Protocol (MCP) helpers of the Anthropic TypeScript SDK, which live under a beta path:

```typescript
import {
  mcpTools,
  mcpMessages,
  mcpResourceToContent,
  mcpResourceToFile
} from "@anthropic-ai/sdk/helpers/beta/mcp";
```

Each function translates MCP types into Claude API types. `mcpTools` handles tools, `mcpMessages` handles the messages of a prompt, and the two `mcpResourceTo…` functions handle resources, as message content or as a file. The purpose is to cut the boilerplate of working with an MCP server's tools, prompts and resources.